**Reading the "bound to a different conversation" message**

"Bound to a different conversation" is a 400 error that the Messages API returns by default for Claude Opus 5.6. It means that a thinking block was sent back, and the system prompt, tools, or messages ahead of that block are no longer what they were. An identical request might succeed on Claude Opus 5.5, so a clean record on that model doesn't show that the code is safe. Check whether the code edits earlier turns before switching.